An agent that used a limit of 8,000 tokens without thinking adds about 16,000 for Claude Sonnet 5.6 at `low` effort and lands near 24,000. That total crosses an SDK threshold. Whenever making room for thinking pushes `max_tokens` past 21,333, the SDK requires the Messages API response to be streamed. The agent's migration to `claude-sonnet-5-6` therefore involves both the larger limit and streaming.